**I'm evaluating a Claude API feature that stores data. Where do I find out what it keeps and when it gets deleted?**

Go to that feature's own documentation page. It states what is held and, where a specific time to live (TTL) applies, how long the data is retained. A TTL is the period after which stored data is purged.

The general commitment behind those per-feature details is that Anthropic purges retained data on the shortest TTL that is practical, and it aims to give customers control over the length of retention. Since APIs and features differ in their storage needs, check each feature you plan to use separately.